**Tucking a v1 endpoint into a `<details>` element**

Say an API has moved from `api.example.com/v1/messages` to `api.example.com/v2/messages` (placeholder addresses). In an Agent Skill on Claude Platform, the v2 address belongs up front under `## Current method`. The v1 address goes inside a `<details>` block that opens with `<summary>Legacy v1 API (deprecated 2025-08)</summary>` and ends by noting that the endpoint is no longer supported. Claude thus has the history available without clutter in the main instructions. The heading placed above that block is `## Old patterns`.